**Q: The commerce-agents tests pass. Does that prove the agents work live on Bedrock, Vertex AI and Foundry?**

No. No test in the repository holds cloud credentials, so no live platform conversation is tested. What `tests/test_platform_seams.py` does is construct each platform client with placeholder credentials and check that both Messages API runtimes bind it. It also checks that each platform's environment variables reach `ClaudeAgentOptions` in both Agent SDK runtimes. Separately, `scripts/verify_all.py` runs both deploy dry runs. The commerce-agents deployment guide advises running a live conversation on your target platform before you rely on it.